`Paragraph`, in the `docx` JavaScript library, is the element that carries layout options and holds its text runs in a `children` array. The docx-js.md tutorial from Anthropic's Resume Generator demo sets three such options: `alignment`, `spacing` with `before` and `after` values, and `indent` with `left` and `right` values.

```javascript
new Paragraph({
  alignment: AlignmentType.CENTER,
  spacing: { before: 200, after: 200 },
  indent: { left: 720, right: 720 },
  children: [
    new TextRun({ text: "Bold", bold: true })
  ]
})
```